**Q: Reading the original MCP tasks proposal, I figured I could skip polling, call `tasks/result` straight away, and have it wait for the job. Would that work?**

Under SEP-1686 (Tasks, created 2025-10-20) you get an error instead. The Model Context Protocol proposal says that retrieving a result while the task is not in `completed` status MUST produce JSON-RPC error `-32602` (Invalid params):

```json
{
  "jsonrpc": "2.0",
  "id": 72,
  "error": {
    "code": -32602,
    "message": "Cannot retrieve result: Task status is 'working', not 'completed'"
  }
}
```

Check the state with `tasks/get` first, and call `tasks/result` once the status is `completed`. SEP-1686 records the design as accepted for the experimental feature in the `2025-11-25` specification, so confirm behavior against the current MCP specification, which is authoritative.